**Q: I copied these lines into our Claude apps gateway's `gateway.yaml` without really understanding them. What do they do, and can I drop any?**

```yaml
listen:
  public_url: https://claude-gateway.internal.example.com
oidc:
  issuer: https://login.example.com
  allowed_email_domains: [example.com]
  userinfo_fallback: true
```

All four govern how developers sign in to Claude Code through your OpenID Connect identity provider (IdP).

- `listen.public_url` is used for the IdP `redirect_uri` and for the gateway's discovery document. It is required unless the listen host is a loopback address.
- `oidc.issuer` identifies your IdP and must serve `/.well-known/openid-configuration`.
- `oidc.allowed_email_domains` rejects id_tokens from outside your organization.
- `oidc.userinfo_fallback: true` exists for IdPs whose id_token omits email or groups. It is harmless otherwise, so leaving it on does no damage if you aren't sure what your IdP sends.